**What telemetry reveals about managed hooks in Claude Code**

From telemetry, an administrator can learn the `type` and `timeout` of a hook defined in managed settings, since fixed-option and numeric fields stay visible. The hook's command, URL, `matcher`, and `if` condition can't be read, as each is replaced with `"[REDACTED]"`. This view of hooks lives in `managed_settings.settings`, the JSON string that Claude Code v2.1.274 and later attach to `claude_code.managed_settings_resolved` OpenTelemetry events when `OTEL_LOG_MANAGED_SETTINGS=1` is set.